**The day-of-week field in `CronCreate` expressions**

The day-of-week field is the last of the five fields in a cron expression given to Claude Code's `CronCreate` tool, which schedules session-scoped tasks. It uses `0` or `7` for Sunday and counts through `6` for Saturday, so `0 9 * * 1-5` means weekdays at 9am local. When an expression constrains both day-of-month and day-of-week, a date matches if either field matches. That behavior follows standard vixie-cron semantics.